To learn what a Claude Managed Agents (beta) session has consumed so far, wait until it goes idle and then fetch the session object, which gives the most recent totals. Tokens appear as `input_tokens`, `output_tokens`, `cache_read_input_tokens` and `cache_creation`. Cost appears as `list_cost`, running time as `active_seconds`, and server-executed tool requests as `server_tool_use`. All seven are cumulative and sit inside the session's `usage` field.